A design agency pays for its self-serve Claude Team plan with a card issued to its parent company, which sits in a different city. The agency's operations lead, Farah, wants invoices to reflect the agency's own location, where Claude is actually used. She has considered getting a second card just for this.

There is a proper route. On self-serve Team plans the billing address automatically matches the payment method, but a customer who needs a billing address that differs from the payment method address can request one. Farah must contact Anthropic's Support team with documentation verifying the primary business location.

Non-US customers provide a VAT registration certificate matching the requested location. US customers provide state of incorporation, business license or tax ID documentation. Once the address is verified, it no longer updates automatically when the agency changes payment methods.